**Q: I hit a spend limit in Claude Code. I assume I'm locked out until someone raises it?**

That depends on whether the message names a reset time. When the request needed usage credits because one of your plan's usage windows ran out, the spend limit message also says when that window resets, with a piece like this:

```text
· your session limit resets 3:45pm
```

Access returns at that time without anyone raising the limit, so waiting is an option. To see your plan's windows and when each resets, run:

```text
/usage
```

If you need to continue sooner, the spend limit can be raised. `/usage-credits` handles that on Pro, Max, and Ultra, and it sends the request to your admin on Team and Enterprise.